# Worked example: one January on a monthly Claude Team plan

A company runs a monthly Claude Team plan whose billing cycle starts on January 1. The figures below are monthly prices for US customers. They leave out taxes and are subject to change. Currency, price and tax treatment differ from region to region, so a customer should check claude.ai/upgrade for the current pricing in their location.

**January 1: the cycle opens.** A monthly Team plan is billed at the start of each cycle for however many seats it holds at that moment. This company has 10 Standard seats at $25 each:

$25 × 10 seats = **$250**, due January 1.

**January 15: five seats are upgraded.** The company moves five of its Standard seats to Premium. An upgrade made partway through a cycle is prorated, meaning that the charge covers only the part of the cycle still to come. With 16 days remaining in a 31-day January and an upgrade amount of $100 per seat, the calculation is:

($100 × 5 seats × 16 days) ÷ 31 days = **$258.06**

That amount does not wait for the next cycle. The payment method on file is charged $258.06 on January 15 itself, because the Team plan collects the prorated amount immediately whenever seats are upgraded. Adding members follows the same rule and also produces an immediate prorated charge.

| Date | Event | Charge before tax |
|---|---|---|
| January 1 | Cycle begins with 10 Standard seats | $250.00 |
| January 15 | Five Standard seats upgraded to Premium | $258.06 |

The two January charges come to $508.06 before tax.